**Q: When should `k12-lesson-plan-creation` not be used?**

The description of this skill, part of Anthropic's anthropics/k12-teacher-skills repository, lists several exclusions. It says not to load the skill for grading, a rubric, assessment feedback, a quiz or a standards lookup. Claude is told to answer those requests directly.

Two other jobs are also outside its scope. One is rewriting a passage. The other is differentiating a lesson that already exists, which belongs to the sibling skill `k12-lesson-differentiation`. That skill adapts an existing lesson into tiered versions (below, at and above proficiency level) and for specific student needs.